# Code review: a plugin usage request that returns 400

A pull request adds a per-member report on top of the Claude API's Get Plugin Usage endpoint. The request under review is:

```http
GET /v1/organizations/analytics/plugins?date=2026-04-02&group_by[]=plugin_name&filter[]=product:claude_code&order=desc
```

**Comment 1: `group_by[]=plugin_name`.** This endpoint breaks usage out by `product`, `rbac_group_id` or `user_id` only, with up to 100 entries, and any other dimension produces a 400. `plugin_name` is a dimension for `filter[]`, alongside `product`, `rbac_group_id` and `user_id`. A per-member report needs `group_by[]=user_id`. Each grouped row then carries the user value as an additional field, and results page through `next_page` just as ungrouped ones do.

**Comment 2: `order=desc` with no `order_by`.** On its own, `order` (`asc` or `desc`) applies to the default sort field, `plugin_name`. That is rejected with a 400 whenever the request also has `group_by[]` or a filter on `product`, `rbac_group_id` or `user_id`, and this request has both. Writing `order_by=plugin_name` explicitly fails in the same way. The other supported sort fields are `distinct_user_count`, `install_count` and `invocation_count`; an unsupported one also returns 400.

**Comment 3: `order` can be dropped.** When `order_by` names a metric, the direction already defaults to `desc`. The default is `asc` for the endpoint's own sort column.

**Comment 4: the filter is well formed.** Entries follow `dimension:value`. Repeating a dimension means OR, mixing dimensions means AND, the cap is 100 entries, and an unsupported dimension returns 400.

Suggested replacement:

```http
GET /v1/organizations/analytics/plugins?date=2026-04-02&group_by[]=user_id&filter[]=product:claude_code&order_by=invocation_count
```